At a logistics firm, every Claude Desktop session runs on a central server and none runs on employees' laptops. The platform lead, Henrik, heard from a peer at another company that an update had added approval prompts for terminal commands, and he prepared to copy the peer's fix onto his server as a precaution.

He should not copy it. Claude Desktop v5.11492.5 (2026-11-13) made most sandboxed shell commands ask first, but it changed nothing about shell prompts in a third-party deployment that runs every session on a server (not an SSH host) and none on the device. Such a server runs its own Claude Code, not the copy that comes with the app.

The peer's fix is the setting `autoAllowBashIfSandboxed`. Henrik must keep it out of that server's managed settings, because the server refuses to start sessions when it is there.